"One address for sending and another for browsing?" asks a developer scripting a chess coaching tool. She wants to send up a text document of game notes, and later see which documents an agent produced during a run.

On Claude Platform both jobs use the same path, `https://api.anthropic.com/v1/files`, and the HTTP method tells them apart. A `POST` with a form field uploads a local file. A `GET` with `scope_id` lists the files of a Claude Managed Agents session, which is one run of an agent.

```bash
# Upload
curl -X POST https://api.anthropic.com/v1/files \
  -H "x-api-key: $ANTHROPIC_API_KEY" \
  -H "anthropic-version: 2026-10-21" \
  -F "file=@path/to/file.txt"

# List a session's files
curl "https://api.anthropic.com/v1/files?scope_id=$SESSION_ID" \
  -H "x-api-key: $ANTHROPIC_API_KEY" \
  -H "anthropic-version: 2026-10-21" \
  -H "anthropic-beta: managed-agents-2026-04-01"
```

The headers differ as well. The session listing sends the beta header `anthropic-beta: managed-agents-2026-04-01`, while this upload request leaves it out.